A technical writer publishes her Markdown design notes from Claude Code and wants them to read like finished documents. She also tracks eight published pages that get republished from elsewhere. Claude Code 2.1.271 improved artifacts, the pages she publishes, on both counts.

Markdown files published as artifacts now render as styled document pages, with a title header, document typography and syntax-highlighted code. Watching grew too. A single session can watch up to 10 published artifacts at once for republishes made elsewhere, where the earlier limit was 5. Her eight pages exceeded the old cap and fit within the new one, so one session is now enough to watch them all.